At a retail analytics company, Siobhan works entirely inside Google Cloud and signs in with the gcloud tool. She needs to fetch a stored file's contents from Claude and wonders where her project and workspace belong in the request.

For Google Cloud (Anthropic managed), the Download File endpoint of the beta Files API puts both in the URL path, ahead of the usual `/v1/files/{file_id}/content`. Authentication is a bearer token printed by gcloud:

```bash
curl https://claude.googleapis.com/v1/projects/$ANTHROPIC_GOOGLE_CLOUD_PROJECT/locations/global/workspaces/$ANTHROPIC_GOOGLE_CLOUD_WORKSPACE_ID/invoke/v1/files/$FILE_ID/content \
    -H 'anthropic-version: 2026-10-21' \
    -H "Authorization: Bearer $(gcloud auth application-default print-access-token)"
```

The location segment is `global`, and `/invoke` sits between the workspace ID and the file path. Siobhan fills in the project, the workspace ID and the file ID; the `$(...)` runs gcloud and inserts the access token when the command executes.